**Pointing Foundry traffic at a different address**

Viktor, a platform engineer, is asked two questions about a Ruby service that calls Claude in Microsoft Foundry: which address does it contact, and can it be sent to another endpoint the team has set up?

The service uses `Anthropic::FoundryClient` from the Anthropic Ruby SDK. Given a `resource` name, the client sends requests to `https://{resource}.services.ai.azure.com/anthropic/`. A resource called `example-resource` therefore leads to `https://example-resource.services.ai.azure.com/anthropic/`.

For any other endpoint, he passes `base_url` in place of `resource`:

```ruby
anthropic = Anthropic::FoundryClient.new(
  base_url: custom_endpoint,
  api_key: "my-foundry-api-key"
)
```

In this snippet `custom_endpoint` holds the team's address. Viktor could also leave it out of the code and set the `ANTHROPIC_FOUNDRY_BASE_URL` environment variable. Either way, the base URL is the alternative to `resource`, so he removes that argument.